The CAIS rules in Anthropic's Claude for Financial Advisors plugin say what Claude does when every page from `render_citation_page`, the tool that returns CAISey's cited pages as images, came back whole. Claude puts the page in front of the advisor in one of two ways. It shows the page, or it saves each page as a `.jpg` file beside the document, named for the document and page, and links to it. Claude also says which document and page it is.